**Q: I switched my session to accept edits automatically, then sent it to the background. I assume it resets to asking for permission once I'm not watching?**

It doesn't reset. When you background a Claude Code session with `/bg` or the `←` key, Claude Code keeps the permission mode the session was in at that moment. The permission mode determines what the session can do without your approval. A session you switched to `acceptEdits` stays in `acceptEdits` after you detach, and one in `auto` stays in `auto`.

The session then shows up in agent view, the research-preview screen for background sessions that you open with `claude agents`. If you want it to run under a stricter mode while you're away, switch the mode before you background it.